Priyanka is writing the dispatcher for a travel-booking assistant built on the Claude Messages API. The model can call many different browser actions, and she wants one routine that recognizes all of them and routes each to the right handler.

She can rely on a shared envelope. Every variant of the `BrowserToolUseBlock` union, whether `find`, `screenshot` or `left_click`, carries the same six fields. Its `type` is `"tool_use"`, its `id` is a string, and its `caller` is a `ToolUseCaller`, which says whether the model invoked the call directly or a server tool did so on its behalf. The `toolset_name` is always `"browser"`. Only two fields change between variants: `name` gives the action, and `input` holds an object specific to that action.

Her dispatcher therefore checks that `toolset_name` is `"browser"`, branches on `name`, and passes `input` to the matching handler.